By default, the Claude Managed Agents beta provisions a container for each session, and the agent's tools execute there. A team that prefers its own servers or VPC for that work needs three things. The first is the declaration:

```
config:{type:"self_hosted"}
```

The second is `ANTHROPIC_ENVIRONMENT_KEY`. The third is a running worker, started from a shell with `ant beta:worker poll` or from SDK code with `EnvironmentWorker.run()`. The resulting arrangement is called a self-hosted sandbox.